**Token endpoint host: a prerequisite for OAuth refresh**

The token endpoint is where an OAuth token gets refreshed, and a self-hosted Claude Managed Agents server needs that endpoint's host to be allowed before a refresh can take place. Without the allowance, the agent keeps its access only as long as the current token is valid and loses it at expiry. Allow the host for every agent that depends on OAuth.